**Was the render finished when the history got summarized?**

A video editing assistant starts exports through async tools on the Claude API, where a tool call can report back more than once. The developer's code marks a call as complete as soon as any `tool_result` block exists for it. With threshold compaction (beta, the `compact_20260112` edit) summarizing long sessions, that test misses unfinished exports.

An async call can have several `tool_result` blocks, and it can still be in progress at the `compaction` block, the block holding the summary. The test is specific: take the latest `tool_result` for that call that comes before the `compaction` block. If it has `status: "running"`, the call counts as running.

So at each compaction, group results by call and read only the last one ahead of the block. A running call means the original messages before the block must be kept.